`.outputConfig(OutputConfig.builder().effort(...))` is the Java SDK call that sets how deeply Claude Opus 5.5, Claude Opus 5.6 and Claude Sonnet 5.6 think. It takes the place of a thinking budget, which these models refuse with a 400 from the Claude API. When no effort is given they run at `medium`; Claude Opus 5 differs, with a default of `high`.

```java
.outputConfig(OutputConfig.builder()
    .effort(OutputConfig.Effort.XHIGH)
    .build())
```